**What "Your own server certificate" leaves out of the tunnel stack**

Under the "Your own server certificate" option, a Claude Enterprise MCP tunnel deployment has neither a setup component nor a renewal job. Renewing the proxy's server certificate before it expires therefore falls to you. The option also carries a warning about the certificate authority (CA): dedicate it to the tunnel. A person who holds a connect token, the token that the tunnel client reads, can impersonate your proxy if your CA will give them a certificate for your tunnel domain.